A deal team lead wants to read every draft deck herself before anyone else sees it, and she asks whether the agent might mail the finished slides to someone on its own. For the pptx-author skill in Anthropic's financial-services repository, the answer is written as a convention: "No external sends." The skill, which builds PowerPoint decks in headless managed-agent sessions, writes a file, and it never emails or uploads it. Its job is to save the deck as `./out/<name>.pptx` and have Claude return that relative path in the final message, so the orchestration layer running the agent can collect it. Sending the deck onward is not something this skill does.